**Writing an error handler for the Plugins API. When do 409 and 413 show up?**

In the Claude Enterprise Plugins API, `409` has three causes: a name is taken, a version's `content_scan` field reads `processing`, or a conflicting upload is in progress. Check `error.details.error_code` when it is present. For example, `plugin_name_taken` means the marketplace already holds that name, while `scan_pending` means you should retry once the content scan finishes.

A `413` means the request body is over the size limit, which depends on the operation. Uploads allow 200 MB, and marketplace validation allows 32 MB. If an archive is too large to validate, trim it or validate the repository by URL.